Ending every signed-in session of a Claude account in a single step requires a web browser. The Claude apps for iOS and Android don't currently offer this control, so searching their menus for it won't help. Sign in to the web version of Claude instead and go to claude.ai/settings/account, the page reached through Settings > Account, where the account-wide sign-out is located.